`usage.output_tokens_details` and mid-conversation system blocks were both added to the Anthropic Ruby SDK in version 1.44.0, released on 2026-05-28, which also added support for `claude-opus-4-8`. Support for `system.message` streaming events came separately, in version 1.50.0 of the Ruby SDK's client on 2026-06-24.